**`mcp-server-office365-builtin.log`**

`mcp-server-office365-builtin.log` is the log file of the local Microsoft 365 connector in Claude Desktop on 3P. The connector writes its sign-in errors and Microsoft Graph errors there. The file sits in the Claude Desktop logs directory:

- macOS: `~/Library/Logs/Claude-3p/`
- Windows: `%LOCALAPPDATA%\Claude-3p\logs\`
- Linux: `~/.config/Claude-3p/logs/`

A second file in that directory, `main.log`, receives configuration parsing and connection lifecycle messages.